Whoever is named as a principal in an Allow statement of a KMS key policy gains access to the key, so the origin of that name matters when you set up a customer-managed encryption key (CMEK) on Claude Platform on AWS. Never take it from an email or a chat message. Take it only from Anthropic's published documentation, which gives the AWS service principal as `aws-external-anthropic.amazonaws.com`.